Session threads separate the work of the agents in a Claude Managed Agents (beta) multiagent session. Every agent gets its own thread to work in, and that thread is where you examine what that specific agent is doing. Multiagent work is not the only origin of these threads, because a workflow run creates session threads as well.